**What carries over when a CLI user opens a local Desktop session**

An existing Claude Code CLI setup follows its owner into local sessions of the Claude Desktop Code tab. Permission rules and allowed tools keep applying, although certain settings keys act differently in the Code tab. Hooks and skills defined in settings work in both places, and so do MCP servers. This happens because both read the same files: `~/.claude/settings.json` and `~/.claude.json` for settings, `~/.claude.json` or `.mcp.json` for MCP servers, and the project's `CLAUDE.md` and `CLAUDE.local.md`.